**Worked example: one week in a Claude Code pilot**

Priya's company is introducing Claude Code, Anthropic's AI coding agent, in phases. Her administrator uses the pilot variant of the launch announcement from Anthropic's Claude Code communications kit, which is written for phased rollouts and sent only to the pilot cohort. The email, titled "You're in the Claude Code pilot," asks her to use Claude Code on at least one real task that week and report back in `#claude-code-pilot`.

**Monday.** Priya opens the Code tab in Claude Desktop and picks her repository. A teammate who prefers the terminal runs `cd` into the same repo and then `claude`, which is the other way to start.

**Tuesday.** She tries starter tasks that require no setup. To get oriented in code she did not write, she asks, "walk me through how the billing module works." Before pushing a branch, she asks, "look at my working diff and tell me what looks risky." Her teammate uses the third kind of starter task, asking Claude to figure out why a flaky test fails.

**Wednesday.** Priya reaches her first multi-file change. Following the extra tip in the pilot message, she presses Shift+Tab until she sees "plan." In plan mode Claude lays out exactly what it intends to do before it touches a file, and she reads the proposal before approving it. The kit calls this the fastest way to calibrate how much to trust Claude.

**Friday.** She posts in `#claude-code-pilot` under the three prompts from the email: what worked, what was annoying and what surprised her. Notes like hers determine how the company rolls Claude Code out to everyone else.